Replaying an earlier Claude answer as history means converting response blocks into request blocks. The Anthropic C# SDK does it with a LINQ projection (`using System.Linq`) over the reply's `Content`, followed by `ToList()`, and the list is wrapped in an `AssistantMessageParam`. Inside the projection, every block passes through `new ContentBlockParam(b.Json)`.

```csharp
List<MessageParam> messages = [new UserMessageParam { Content = "Hello" }];
var first = await client.Messages.Create(new MessageCreateParams
{
    Model = "claude-opus-5-6", MaxTokens = 1024, Messages = messages,
});

messages.Add(new AssistantMessageParam { Content = first.Content.Select(b => new ContentBlockParam(b.Json)).ToList() });
```